**`include_inherited=true` on the Claude Tag list endpoints**

`include_inherited=true` works on two list endpoints of Anthropic's beta API for Claude Tag, List Slack Channels and List Slack Workspaces:

```
GET /v1/organizations/claude_tag/slack_channels
GET /v1/organizations/claude_tag/slack_workspaces
```

With it, the `settings` of each listed channel or workspace holds what applies in that item. If a settings level could not be read, the request fails with 503 rather than resolve against that level. Pagination is tied to the parameter: a `page` cursor resumes only a request that has the same `include_inherited` value.